A reviewer is puzzled by a pull request for a Python tool that names paint colors. It moves the tool from Claude Models on Google Cloud (Google managed) to Claude Models on Google Cloud (Anthropic managed), and the new code seems to have lost its project setting. The removed lines were:

```python
from anthropic import AnthropicVertex

project_id = "MY_PROJECT_ID"
region = "global"

client = AnthropicVertex(project_id=project_id, region=region)
```

The added lines are:

```python
from anthropic import AnthropicGoogleCloud

client = AnthropicGoogleCloud()
```

Nothing is missing. In the Python SDK, `AnthropicGoogleCloud` reads the project ID and the workspace ID from environment variables, so neither is passed when the client is created. The reviewer should confirm that the deployment sets those variables.

The tool's Messages API calls can stay unchanged, with two exceptions: model IDs may need updating, and each feature used must be checked against the new offering's feature support.